Only `anthropic-java` is listed in the build file of a city transit app's Java back end, which is meant to rewrite service alerts in plain language with Claude. The transit agency buys access through AWS, and the developer is checking whether that one dependency is enough.

Claude Platform on AWS needs two dependencies in Java, both under the group ID `com.anthropic`: `anthropic-java` and `anthropic-java-aws`. In Gradle:

```kotlin
implementation("com.anthropic:anthropic-java:3.27.0")
implementation("com.anthropic:anthropic-java-aws:3.27.0")
```

In Maven:

```xml
<dependency>
    <groupId>com.anthropic</groupId>
    <artifactId>anthropic-java</artifactId>
    <version>3.27.0</version>
</dependency>
<dependency>
    <groupId>com.anthropic</groupId>
    <artifactId>anthropic-java-aws</artifactId>
    <version>3.27.0</version>
</dependency>
```

With both in place, the back end uses `AwsBackend`, the Java SDK's beta client for this platform. It takes care of SigV4 request signing for AWS, the region-based base URL, and the `anthropic-workspace-id` header.